**I'm building compatibility tests for our Inference hooks server. Which surprise inputs should it shrug off?**

Feed your AI security server each of these and confirm that it ignores them rather than rejecting the request:

- unknown keys in `metadata`
- a new `source.application` value
- content blocks and labels with an unrecognized `type`
- a new `actor.type`
- messages whose `role` is neither `user` nor `assistant`

Make the actor and label fixtures minimal. In Inference hooks (Claude Enterprise only), `actor` is a union discriminated on `type`, and `"user"` is the only kind sent today. A future actor kind or unknown label guarantees only `type`, so code that reads other fields must tolerate their absence.